**Tool loop: a definition for Claude API thinking**

A tool loop is the exchange in which Claude calls a tool, the application returns the result, and Claude carries on. The Claude API treats the whole loop as a single assistant turn, whether it spans two requests or ten. A user message carrying tool results extends that turn, and only Claude's full response closes it. On models that support thinking with tool use, such as Claude Opus 5.6, the need to think is judged afresh on every request, so any response in the loop may arrive without a `thinking` block.